# Troubleshooting: an expected method is missing under `client.organization` (Anthropic TypeScript SDK)

Some organization resources in the Anthropic TypeScript SDK have fewer methods than their neighbors, or sit at a deeper path than expected.

**There is no `update` on `client.organization.rateLimits`.** The organization-level resource has just one method, `list({ ...params })`. It calls GET /v1/organizations/rate_limits and returns `OrganizationRateLimitsPageCursor`. The rate limit `update` method belongs to a different resource, the workspace-level `client.organization.workspaces.rateLimits`.

**There is no `retrieve` or `create` on an analytics sub-resource.** Each of `summaries`, `users`, `apps.chat.projects`, `connectors`, `plugins`, `skills` and `artifacts` under `client.organization.analytics` provides `list({ ...params })` and nothing else. Every such call is a GET below /v1/organizations/analytics/, and its result is a page cursor type, meaning a type whose name ends in `PageCursor`.

**Project analytics cannot be found directly under `analytics`.** Chat app projects are reached through `apps` and then `chat`, mirroring the URL /v1/organizations/analytics/apps/chat/projects:

```ts
const projects = await client.organization.analytics.apps.chat.projects.list({ ...params });
```

The return type is `AnalyticsProjectActivitiesPageCursor`.

**There is no `list` on `client.organization.complianceSettings`, and no ID to pass.** The path /v1/organizations/compliance_settings contains no ID. Read the settings with an empty argument list, and change them by passing only a parameters object:

```ts
const current = await client.organization.complianceSettings.retrieve();            // GET
const changed = await client.organization.complianceSettings.update({ ...params }); // POST
```

Either call yields `OrganizationComplianceSettings`. In both snippets, `client` is an SDK client and `params` holds the parameters for the call.